**Running a single `claude -p` prompt at fast speed on Agent Platform**

A scripted, non-interactive Claude Code run on Google Cloud's Agent Platform can use fast mode (lower latency, higher cost per token) when the command line names a supported model and includes the setting. The supported models there are Fable 5.2 and Opus 5.6, run in the global region or the US or EU multi-region.

```bash
claude -p "Summarize this project" --model claude-fable-5-2 --settings '{"fastMode": true}'
```

The model goes in `--model`, and `{"fastMode": true}` goes in `--settings`. Saving that value in user, project, local or managed settings does nothing on this provider.